**Filling in a vendor form for Enterprise Frontier Safeguards**

*Q: Procurement wants two fields from me for Enterprise Frontier Safeguards: maturity and governing terms. I wrote "generally available" and left the second blank. What's correct?*

Change the first field to beta, because Enterprise Frontier Safeguards (EFS) on Claude Platform is a beta offering. For the second, EFS is available under your agreement with Anthropic. Examples of such agreements are the Internal use only terms, the Commercial Terms of Service (https://www.anthropic.com/legal/commercial-terms), and the Service Specific Terms (https://www.anthropic.com/legal/service-specific-terms). If procurement asks what EFS gives you, one answer is access to customer-managed keys, where Anthropic encrypts your data with a key held in your own key management service. EFS isn't the only path to that feature, since Enterprise Data Controls also provides access.